**I'm reviewing our message-handling code for a Claude Fable 5.2 agent. Is there a checklist of things that count as editing history?**

Claude Fable 5.2 has preserved thinking, so the Claude API requires each replayed `thinking` block's `signature` to match the messages before it. Look for these edits:

- truncation of earlier turns
- client-side compaction
- a per-turn reminder that is injected and then stripped
- old tool results trimmed later
- media dropped by a size cap
- a lossy round trip through your app's own message types

Any of them loses the reasoning after the edit point (`drop_block`) or fails the request (`error`). Extend the review to the `system` prompt and the set of `tools`, which the signature also covers. The API's own threshold compaction and context editing don't count as edits.